**What clicking Test setup sends**

**Test setup**, a button in the Claude Console's customer-owned storage flow, issues the request that the Claude Admin API exposes as External Storage activation. An External Storage is Anthropic's record of a bucket in your own cloud account, which the Console calls a storage destination. Clicking the button therefore asks Anthropic to check your bucket's setup, exactly as the `activate` call does. Customer-owned storage belongs to Enterprise Frontier Safeguards, which is in beta.